**Q: My wallet in TRES shows `ethereum` as its `parentPlatform`, but we use the same address on Arbitrum and Polygon. Am I right that it can still be configured separately for each of those?**

You're right. In TRES, an internal account's `parentPlatform` is the top-level chain family rather than one specific network. According to the tres-settings-management skill in the TRES Finance plugin, the `ethereum` family covers Ethereum, Arbitrum, Polygon and others. A single wallet address on the `ethereum` parentPlatform can have platform-specific settings for each L2, so your address can carry one set of settings on Arbitrum and a different set on Polygon.